# How to Initialize a New Skill with init_skill.py

The skill-creator skill in Anthropic's financial-services repository (financial-analysis vertical plugin) is a guide for building skills, which are packages of instructions and bundled files that extend Claude's capabilities. These instructions follow its Step 3, initializing, and the cleanup that comes afterward.

**1. Check whether the step applies.** Skip initialization only if the skill already exists and needs iteration or packaging. For a skill made from scratch, the skill-creator skill says to always run the `init_skill.py` script.

**2. Run the script.** Supply the skill's name and an output directory:

```bash
scripts/init_skill.py <skill-name> --path <output-directory>
```

**3. Review what was generated.** The script does four things:

- It creates the skill directory at the specified path.
- It generates a template for SKILL.md, the skill's required instruction file, with proper frontmatter and TODO placeholders.
- It creates example resource directories named `scripts/`, `references/` and `assets/`.
- It adds example files to each directory, which can be customized or deleted.

**4. Edit for the right reader.** Step 4 begins here. The skill is being made for another instance of Claude to use, so fill it with information that is beneficial and non-obvious to Claude. Procedural knowledge, domain-specific details and reusable assets are the kinds of material to consider.

**5. Remove the leftovers.** Delete any example file or directory that the skill does not need. The examples in the three resource directories exist to demonstrate structure, and most skills won't need all of them.